Progress updates are `tool_result` blocks that are both late and running. In async tools on the Claude Messages API, "late" means the block is a further result for an earlier call, matched by `tool_use_id`, and "running" means its `status` says the work continues. The new output goes in `content`:

```json
{
  "type": "tool_result",
  "tool_use_id": "toolu_01",
  "content": "Job 12: 120 of 228 tests done so far. FAILED test_login",
  "status": "running"
}
```

A block like this lets Claude see output, here a failed test, before the job finishes.